Turning the contents of a document into a structured format is one job a developer can give Claude by supplying the file as a PDF. Helping with a translation is another, as are finding the key information in legal paperwork and working through a financial report. Questions can target tables, charts, and pictures as well as the running text. On Claude Platform, the feature behind all of these tasks is named PDF support.